**Retrying a failed RTMS signaling connection**

A failed first try at the signaling WebSocket does not end the Zoom plugin's Real-Time Media Streams (RTMS) bot example (anthropics/knowledge-work-plugins). The bot tries again after a pause of constant length, set by `config.connection_retry_delay_ms`, until the number of tries reaches `config.connection_max_attempts`. No pause follows the last try; the bot throws this error instead:

```javascript
throw new Error(
    `Failed to connect signaling WebSocket after ${config.connection_max_attempts} attempts`
);
```

Each try is a call to `connectSignalingSocket`, and the loop around those calls is the function `connectSignalingWithRetry(signalingUrl, sessionKey)`.